The internal loop for server-executed tools lives inside Anthropic's infrastructure, and an application calling the Claude API does not participate in it. With a tool such as `web_search`, Claude runs a search, reads what comes back, and determines whether another search is needed, repeating until it has what it needs. The loop is bounded by an iteration limit. If Claude reaches that cap mid-task, the response carries `stop_reason: "pause_turn"`.